An adverse event in a trial may stem from the underlying disease running its natural course, from a concurrent illness, from concomitant therapy, from a study-related procedure, from an accident or from some other external factor. Causes like these must be weighed when relatedness is evaluated, yet the study intervention itself must always remain suspect. That requirement is set out in the NIH/FDA clinical trial protocol template that Anthropic includes in the clinical-trial-protocol skill of its anthropics/healthcare repository.